A DevOps engineer for a travel-booking site is automating workspace setup on Claude Platform on AWS. His script registers the company's AWS KMS key successfully, then fails one step later when linking it to the workspace. He had also been hunting for a "test this key" call to insert between the two steps.

For customer-managed encryption keys (CMEK) on this platform, no separate validation step exists. Attaching the key to a workspace is the check: the attach call performs an encrypt/decrypt round, so a key policy problem shows up then and not at registration. He should review whether the policy grants access to the `aws-external-anthropic.amazonaws.com` service principal.

Keys can be registered and attached in the Claude Console, or through the external key endpoints, which are authorized by IAM actions. His script should report errors from the attach step clearly.